Anyone looking for lessons on prompt caching and its rules while using Claude through Vertex AI can find them in Claude Academy, next to lessons on extended thinking, image support and citations. They appear in the sixth module of the course "Claude on Google Cloud", between Retrieval Augmented Generation and Model Context Protocol, and that module is named "Features of Claude".